**A user's own MCP servers still appear after deployment**

After an administrator deploys `managed-mcp.json` to fix the MCP server set in Claude Code, personally configured servers should vanish from the listing. Seeing them anyway means the file isn't being read, and the two things to inspect are where the file was placed and what permissions its parent directories have. A healthy result includes nothing but the file's servers and those supplied by `managedMcpServers`. The command that reveals either result, run on a managed machine, is `claude mcp list`.